After revoking a setup token, a team might assume that everything the token registered on its Claude Enterprise MCP tunnel is gone. The assumption is wrong for certificate authorities (CAs). Anthropic goes on trusting a CA after the token behind it has been revoked, and no email from Anthropic announces CA changes, which leaves the watching to the organization. Ending that trust takes a separate step: an Owner revoking the CA.